**A forgotten terminal tab is holding the conversation**

Elena, a graduate student, resumed yesterday's Claude Code conversation in a terminal tab and left it open. Later she opens the same stopped session's row in agent view and gets:

```text
Can't open — this session is running in another terminal
```

This message means that a process other than a background session has the conversation open on this machine, for example a `claude -p` run or a terminal where you resumed it. The row also shows `Open in a terminal`. Claude Code refuses because a second process would write to the same transcript.

Elena has two options. She can continue the conversation where it's running, in her open tab. To open it from agent view instead, she exits the process that has the conversation open, or lets it finish, and then tries again.